Two kinds of request draw a 400 when a developer configures where a vault secret is substituted in Claude Managed Agents (beta). The first leaves the environment variable credential with no enabled location, as when `{"header": false}` is sent to update a header-only credential. The second passes `null` in place of the object or either boolean, when the field should simply be left out. To see the state that resulted from a successful call, read the response, which always carries resolved `header` and `body` values in `injection_location`.